`assigneeUserId` is the parameter in TestDino's session tools that names the person assigned to an exploratory testing session. Despite the "UserId" in its name, it accepts either a user ID or an email address. The testdino-sessions skill, part of the TestDino plugin in anthropics/claude-plugins-community, states this rule and includes "assign a session to alice@example.com" among its sample requests.